`message_delta` is the Claude API stream event that carries message-level updates, including token usage information. An application that tracks how many tokens a streamed response consumed reads this event. On the wire, it looks like this:

```
event: message_delta
data: {"type":"message_delta","delta":{"stop_reason":"end_turn"},"usage":{"output_tokens":12}}
```

In this example, the `usage` object reports 12 output tokens, and the same event also gives the message's `stop_reason`.